Priya maintains a small client library for her university lab. A reviewer has asked whether her handling of code-run results covers every form that the content can take, and she wants a complete list.

In the Claude Messages API, the content is a union, meaning a type whose value is one of several alternatives. `CodeExecutionToolResultBlockContent` has three of them:

- `CodeExecutionToolResultErrorObject`
- `CodeExecutionResultBlock`
- `EncryptedCodeExecutionResultBlock`

Its param counterpart, `CodeExecutionToolResultBlockParamContent`, also has three:

- `CodeExecutionToolResultErrorParam`
- `CodeExecutionResultBlockParam`
- `EncryptedCodeExecutionResultBlockParam`

Three branches per union are enough for full coverage: an error, a result and an encrypted result. One naming detail needs care. The two result types simply gain the suffix `Param`, while the error type changes its ending from `ErrorObject` to `ErrorParam`.